Custom UI recording layouts in a Zoom Meeting SDK app on Windows are served by `onCustomizedLocalRecordingSourceNotification(ICustomizedLocalRecordingLayoutHelper*)`. Smart recording has two callbacks of its own: `onEnableAndStartSmartRecordingRequested(IRequestEnableAndStartSmartRecordingHandler*)` and `onSmartRecordingEnableActionCallback(ISmartRecordingEnableActionHandler*)`. The partner-built Zoom plugin's example listener, `MeetingRecordingCtrlEventListener`, gives each of the three a body holding only a comment. The interface that defines them is `IMeetingRecordingCtrlEvent`.

```cpp
void MeetingRecordingCtrlEventListener::onCustomizedLocalRecordingSourceNotification(
    ICustomizedLocalRecordingLayoutHelper* layout_helper
) {
    // Used for custom UI recording layout
}
```